**Why can't I find `delete` for a service account or federation rule?**

*I'm cleaning up old organization resources with the Anthropic Python SDK and expected a delete method everywhere.*

Federation issuers, federation rules and service accounts have no listed `delete` method. Each offers `archive` instead:

```python
client.organization.federation.issuers.archive(federation_issuer_id)
client.organization.federation.rules.archive(federation_rule_id)
client.organization.service_accounts.archive(service_account_id)
```

Every one of these sends a POST to the resource's ID path with `/archive` appended. For a service account, that is /v1/organizations/service_accounts/{service_account_id}/archive. The return value is the resource's own type, so the three calls give you a `FederationIssuer`, a `FederationRule` and a `ServiceAccount`, in that order.